"What qualities of this system can be adjusted?" is the question Claude is told to consider when choosing parameters for generative art. The focus is on which properties need to be tunable rather than on "pattern types". Candidates include quantities, scales, probabilities, ratios, angles and thresholds, plus colors. A seed is always present:

```javascript
let params = {
  seed: 12345,  // Always include seed for reproducibility
  // colors
};
```

This `params` object is the parameter structure of the algorithmic-art skill, found in Anthropic's anthropics/skills repository on GitHub.